**Q: We lose leads because people message us at 10 p.m. on a Saturday and nobody answers until Monday. Is there a Claude for Small Business workflow for that?**

Yes, the `/speed-to-lead` command is built for it. It answers new inquiries on nights and weekends, offers real meeting times in its replies, and logs the inquiries to your CRM. It is one of the growth workflows in the Claude for Small Business plugin. Keep in mind that every workflow in the plugin starts in approval mode, so nothing sends until you say so; once you trust it, you can let it run on its own schedule.